**`signature` also names the producing model**

The `signature` of a `thinking` block stores two kinds of information on Claude models with preserved thinking, such as Claude Mythos 5.2 and Opus 5.5+: the conversation that led to the block and the model that generated it. The Claude API handles the model question on its own track. A model check decides whether the model now being called can read the block at all, independently of the preserved-thinking match, which compares the resent `system` prompt, `tools` and prior messages with the recorded ones.